**External Storage: the record that stands for your bucket**

In Enterprise Frontier Safeguards (EFS), which is in beta, customer-owned storage keeps a workspace's Sealed Safety Data in a bucket in your own cloud account. The Admin API represents that bucket with an object called an External Storage. The object is Anthropic's record of the bucket and not the bucket itself.

The record can exist first. You are allowed to register an Amazon S3 bucket that you have not created yet, and the Claude Console uses the registered details to fill in your setup file.

A record points to its bucket through `provider_config`, which has four fields for Amazon S3. The `type` is `aws`, the `account_id` is the 12-digit ID of the AWS account that owns the bucket, and `bucket_name` and `region` say what the bucket is called and where it is.

A new registration comes back in this shape:

```json
{
  "type": "external_storage",
  "id": "estrg_01SDCCSbTxrXDpWc1phhtcfK",
  "display_name": "Claude retention",
  "provider_config": {
    "type": "aws",
    "account_id": "111122223333",
    "bucket_name": "acme-claude-retention",
    "region": "us-east-1"
  },
  "status": {
    "type": "pending_configuration"
  },
  "setup_template_version": null,
  "created_at": "2026-10-08T17:00:00Z",
  "updated_at": "2026-10-08T17:00:00Z"
}
```

At this point `status.type` reads `pending_configuration` and `setup_template_version` is `null`. The `id` begins with `estrg_`, and later setup steps use it, so store it.

A bucket gets one record. If you try to register the same bucket again, Anthropic refuses the request. To recover a registration that already exists, call `GET /v1/organizations/external_storage`, which lists your External Storage.